To give Claude Code's subagents and workflow agents a default effort level, choose among `low`, `medium`, `high`, `xhigh`, and `max`, then assign the value to the environment variable `CLAUDE_CODE_SUBAGENT_EFFORT`. Support starts with Claude Code v2.1.315. The default you pick will not carry over to teammates, forks, or forked skills, since the variable doesn't apply to them. A settings file applies it every time `claude` runs:

```json
{
  "env": {
    "CLAUDE_CODE_SUBAGENT_EFFORT": "high"
  }
}
```